In-meeting event listeners are registered only after the user has joined, and joining starts only after initialization has succeeded, in the Zoom plugin's Pattern 3 example from anthropics/knowledge-work-plugins. Nested `success` callbacks produce this order: the one on `ZoomMtg.init()` triggers the join, and the one on the join sets up the listeners. The meeting password is passed under the key `passWord`, spelled with a capital W, next to `signature`, `sdkKey`, `meetingNumber` and `userName`, all as options of `ZoomMtg.join()`.

```javascript
passWord: credentials.password,
```